If deploying Claude for Outlook from Integrated apps in the Microsoft 365 Admin Center fails, check how your admin role was granted. An account holding the required role as a permanently active assignment gets around the problem, while a PIM-eligible role that you activated is not recognized by that page. In the meantime, people can install the add-in on their own. The cause is known Microsoft issue 11126536, which affects organizations using Microsoft Entra Privileged Identity Management (PIM) for admin roles.